The wall-clock ceiling that a Claude eval runner sets for each case caps total elapsed time regardless of whether the stream looks alive. It succeeds where an inactivity timeout fails, because a hung streaming connection can go on sending keepalives indefinitely. When the ceiling fires, the slot is freed and no more retries are made. It has one limit: the underlying request is not aborted and may continue running in the background.